**Why does Claude Code warn about my `Write(path)` permission rule at startup?**

*Got a startup warning about `Write(...)` and `Glob(...)` rules in my permissions. What should they be?*

Claude Code 2.1.210 (July 14, 2026) added that warning. It appears at startup for permission rules written in any of three forms, where `path` stands for the path in your rule:

```text
Write(path)
NotebookEdit(path)
Glob(path)
```

The forms to use instead are these two:

```text
Edit(path)
Read(path)
```

Go through your permission rules, find the path-based ones that name `Write`, `NotebookEdit` or `Glob`, and rewrite each as an `Edit(path)` or `Read(path)` rule.